A teacher's own edits are meant to survive when Claude revises lesson materials. Wording in a Claude Doc that no longer matches Claude's original is taken as a person's change and is not touched, except where it is the very part the request covers. Affected artboards on the Design canvas are read first and altered only as requested, and the canvas itself is never rebuilt. Before any of this, the update goes into the content file `lesson.json`. These revision rules come from the `k12-lesson-plan-creation` skill in anthropics/k12-teacher-skills.